A sales rep has looked up a buyer and now wants to keep the record and start outreach, without creating a duplicate entry. The Apollo plugin's enrich-lead skill offers two relevant next actions after the contact card appears.

"Save to Apollo" creates the person as a contact through `mcp__claude_ai_Apollo_MCP__apollo_contacts_create`, with this deduplication setting:

```
run_dedupe: true
```

"Add to a sequence" works differently. Claude first asks the user which outreach sequence to use and then runs the sequence-load flow. The Apollo plugin's sequence-load skill, `/apollo:sequence-load`, loads leads into an outreach sequence and handles dedup and enrollment.

The rep picks the first action to store the buyer in Apollo, or the second and names a sequence when Claude asks.